The **Seats and spend caps** step of the Claude for Government tenant setup wizard may say that there are no seats to distribute. When it does, the tenant administrator can continue to the next step. There is a consequence to handle, however: each organization then needs a seat tier of its own before its members can use Claude. Seat tiers are what set each person's spend limits.